**Q: Once someone uses Claude in a workbook, the pane pops up again when the file reopens. How do we stop that, and will old files be fixed too?**

By default, Claude for Excel, PowerPoint, and Word mark a file to reopen Claude automatically when a user opens Claude in it. The mark is the `Office.AutoShowTaskpaneWithDocument` setting. Add `auto_open.default_on` to the add-ins' `disabled_features` configuration key and they no longer mark files this way. The slug changes a default and removes no feature, so users can turn auto-open back on in settings.

Old files are not fixed automatically. A file that is already marked keeps reopening Claude until someone opens it, turns off **In this file** under **Auto-open Claude** in the add-in's settings, and saves it.